Priya, a site reliability engineer, hid a tracing header from the request descriptions her proxy sends to Anthropic. The next day she found its real value in the destination server's logs and filed a bug.

The self-hosted Agent Proxy is working as designed. Redaction affects the check, the description of a request that the proxy sends Anthropic before forwarding it. It doesn't change the values in the forwarded request, so the destination host receives the real header.

This has a consequence when the destination is one of Anthropic's own hosts. The real values of whatever Priya redacts still reach Anthropic, or the provider that serves the site, because they travel in the request itself. A third-party provider serves `code.claude.com/docs` and `claude.com/docs`, for example, so a session's request to either carries the unredacted header to that provider.